Rejoin URL handling in a Zoom Contact Center iOS integration has its own hard guardrail in the `contact-center/ios` skill of the partner-built Zoom plugin for Claude. The rule reads: "Keep rejoin URL handling connected to the video service path." The rejoin flow is one of the topics that the skill covers for the Zoom Contact Center SDK for iOS, and the skill lists `videoService` among that SDK's four services.